Bug finding in Claude Opus 4.8 scores higher than prior models on two measures in internal evals: recall, how many real bugs get reported, and precision, how many reports are real bugs. A conservative review prompt can hide part of that gain. The model may dig into the code just as deeply but convert fewer of its investigations into reported findings, with lower-severity bugs most affected. Precision typically rises under such a prompt, while measured recall can fall.